A backend developer at a travel company is writing the endpoint that will supply Claude Desktop's per-user settings. He named a field `models` because it read well, and the app behaves as if the field were never sent.

His endpoint is a bootstrap server, and the exchange has a fixed shape. At launch, Claude Desktop authenticates and sends `GET <bootstrapUrl>` with `Authorization: Bearer <token>`, or with the request headers the organization configured. The server returns a JSON object whose keys are the same managed-configuration key names documented in the configuration reference. The app validates each key against the response schema, drops anything it doesn't recognize, and applies the result as the effective configuration. An invented name like `models` is dropped, so he uses the documented key:

```json
{ "inferenceModels": ["claude-sonnet-5"] }
```